**Q: How many tools in the Affinity plugin for Claude, and how do they break down?**

The Affinity listing in the Claude marketplace names 24 tools, and their names fall into two groups. Three begin with `create_`:

- `create_list_entry`
- `create_note`
- `create_reminder`

The other 21 begin with `get_`. Their names refer to companies, people, the current user, lists, entity fields, meetings, notes, reminders, relationship strengths and transcript fragments. Examples are `get_company_info`, `get_lists`, `get_meetings` and `get_transcript_fragments`. No other prefix appears among the 24 tool names.